# The application's side of the conversation

In Claude Managed Agents, a beta feature, an application talks to a session by sending user events. There are six types, and they fall into two groups.

Three of them start or steer work. `user.message` carries text, image, or document content. `user.define_outcome` gives the agent an outcome to work toward. `user.interrupt` stops the agent while it runs.

The other three respond to something the agent did.

- `user.custom_tool_result` responds to a call to one of your custom tools.
- `user.tool_confirmation` approves or denies a tool call when a permission policy requires confirmation. It applies to agent, MCP, and custom tool calls alike. On `agent.tool_use` and `agent.mcp_tool_use` events, the `evaluated_permission` field, usually accompanied by `evaluation`, records how the call was evaluated.
- `user.tool_result` exists only for sessions whose environment is `self_hosted`. There, your integration is responsible for supplying the `agent_toolset` results. The SDK helpers and the CLI send them automatically.

The two result events are easy to confuse because of their names. The word `custom` is the guide: tools you defined are answered with `user.custom_tool_result`, and `agent_toolset` results in a self-hosted session go in `user.tool_result`.

One kind of content travels in a single direction. When Anthropic model policy withholds something from an agent event, the message content holds this placeholder:

```json
{"type": "redacted"}
```

The block has no other fields, and only the platform emits it. An application that quotes earlier agent output inside a new `user.message` has to drop such blocks first, because a user event containing one is rejected by the API with a 400 error.